**Q: New admin here. How do I define SSH connections for Claude Desktop through managed configuration? What fields go in?**

The key is `sshConfigs`, which is in Beta. It was documented with Claude Desktop v4.23118.0 (2026-11-05), and earlier versions already read it. In JSON it lives at `codeSurface.sshConfigs` and is an array with one object per connection. The members `id`, `name`, `sshHost` and `sshIdentityFile` are strings, and `sshPort` is an integer, so a real port value goes in without quotes.

```json
{
  "codeSurface": {
    "sshConfigs": [
      {
        "id": "<string>",
        "name": "<string>",
        "sshHost": "<string>",
        "sshPort": "<integer>",
        "sshIdentityFile": "<string>"
      }
    ]
  }
}
```